**Q: Did Gumroad's engineers push back on adopting Claude? I'd guess at least some did.**

Some did at first. Anthropic's case study on Gumroad, the e-commerce platform for digital creators, says some engineers were reluctant to switch to an Integrated Development Environment (the application in which developers write code) that would support Claude. Every engineer has since made the switch. Founder and CEO Sahil Lavingia compared it to food: "There's no way to know how delicious something is without tasting it." To get people to try it, he said he "had to do a little 'Founder Mode'," and that "it did not take more than a couple months for the entire team of 30+ people to be on board."